A developer of a recipe-recommendation app deploys a service that signs in to the Claude API with its platform identity token instead of a stored key. Sign-in is rejected, and she prepares to spend the afternoon copying tokens off the server and comparing fields by hand.

There is a faster first step. Workload Identity Federation, which exchanges an identity provider's JWT for a short-lived Anthropic token, keeps an authentication history page in the Claude Console: https://platform.claude.com/keys/workload-identity?tab=history. For recent exchange attempts, it shows the issuer and federation rule that Anthropic evaluated, the JWT claims it inspected, and the validation step that failed.

The `401` response itself only says `Authentication failed`, so the history page is where the reason lives. Reading it usually removes the need to decode the JWT and check each claim manually.